**Settling a small argument with a colleague: she says Canada got Claude.ai and the iPhone app before Europe did, and I think it was the other way around. Who's right?**

You are. Anthropic launched Claude.ai and the Claude iOS app in Europe first, in May 2024. The launch in Canada followed the next month, in June 2024. The order applied to both products named here, Claude.ai and the iOS app: each reached Europe in May 2024 before reaching Canada in June 2024.